Giving a Claude Managed Agents agent stored context takes three steps: create, seed, attach. Creation is `POST /v1/memory_stores` with `name` and `description`, where the description is text the agent gets to see. Seeding sends a body like `{"path":"/context.md","content":"..."}` to `POST /v1/memory_stores/$MEMSTORE_ID/memories`. Attachment happens in a session's or deployment's `resources` array:

```json
"resources":[{"type":"memory_store","memory_store_id":"memstore_...","access":"read_write","instructions":"..."}]
```

The agent then finds the content beneath `/mnt/memory/<store-name-slug>/`, at the exact location reported by `mount_path` on the resource. This object is called a memory store.